**Hi! My employer just invited me to their Claude Team organization, and I have lots of work in my personal Claude account. Do I need to export it all first and then bring it over?**

No export is needed. When you join a Claude Team or Enterprise organization, you can bring much of your personal account's work directly into the organization's workspace. Two limits apply. First, not everything moves. Second, it works only if you use the same email address for your personal account and for the organization. If your personal Claude account uses one address and your employer's organization uses another, this direct move isn't available to you.